**Log lines from the Anthropic git proxy**

The Anthropic git proxy leaves two markers in the output of a Claude Code self-hosted runner. At startup, the runner prints:

```
Registering as opted in to Anthropic-managed git (--use-anthropic-git-proxy)
```

After that, Anthropic decides session by session whether to serve git. Each session it serves produces a `[runner:session]` log line containing `governed git ACTIVE`. A session that Anthropic doesn't serve fails to start. These runners belong to self-hosted environments, in public beta on Team and Enterprise plans.